"Add custom connector" is the option in Claude's Connectors settings that begins connecting Claude to a remote MCP (Model Context Protocol) server hosted on the internet. It appears in a dropdown after clicking the "Add" button at the top-right of the window. Selecting it opens a dialog that prompts for the remote MCP server URL. After entering the URL, click "Add" to proceed with the connection.